Invocation logging is a service that Amazon Bedrock provides for capturing prompts, the input you send to Claude, and completions, the output Claude returns. It is something you turn on for your own usage, including calls made to the `bedrock-runtime` endpoint. Enabling the service gives neither AWS nor Anthropic any access to your content.